`closing_action` is a setting under `## NDA triage preferences` in the CLAUDE.md file of Anthropic's commercial-legal plugin (claude-for-legal repository). The nda-review skill tells Claude to read it and, if it is configured, append it verbatim at the end of every output. One example configuration is:

```
closing_action: "Forward this output and the NDA to your contracts
manager."
```

If `closing_action` is not configured, Claude is to append: "Route final NDA through your standard approval process."